Claude Code Remote Control, Computer access, Dispatch and session sharing links are all unavailable while the HIPAA configuration is applied to a Claude Enterprise organization. Remote Control continues a local session from a phone or browser. Computer access lets sessions and scheduled tasks that run in the cloud use a linked computer's files, apps and browser. Dispatch is the Cowork agent that runs tasks in the background. Each is rated Not available, meaning it is off and no setting turns it on.